Writing a log line for every streamed event in a ski-trip packing assistant, a Python developer reaches for `event.id` everywhere so that related lines can be grouped. That works for finished messages only.

In Claude Managed Agents (beta), the live preview events `event_start` and `event_delta` have no `id` of their own. They carry the ID of the event they preview, and the Python attribute differs by event type:

```python
match event.type:
    case "event_start":
        key = event.event.id      # previewed type: event.event.type
    case "event_delta":
        key = event.event_id
    case "agent.message":
        key = event.id
```

All three hold the same value for one message, so `key` works for grouping log lines and for keying the map of previews. On `event_start`, `event.type` is just `"event_start"`; the type being previewed, `agent.message` or `agent.thinking`, is in `event.event.type`.